**Q: To look up External Storage with the Anthropic Terraform provider I just pass the ID, and it always starts with `estrg_`, yes?**

The ID is all you need, but "always" is wrong. The only required argument of the `anthropic_beta_external_storage` data source is `external_storage_id` (String), the External Storage ID, which starts with `estrg_`:

```hcl
data "anthropic_beta_external_storage" "example" {
  external_storage_id = "estrg_..."
}
```

The exception applies through Claude Platform on AWS. There, storage whose `provider_config.type` is `aws` has its bucket ARN as its ID instead, in the form `arn:<partition>:s3:::<bucket_name>`, where `<partition>` is the partition of the bucket's region. The read-only `id` attribute follows the same format in both cases.